**package_skill.py from skill-creator: what's the command, and can I choose where the zip goes?**

Yes, you can choose the destination. The skill-creator guide in Anthropic's plugin-dev plugin (repository `anthropics/claude-plugins-official`) packages a skill by running the script with the path to the skill's folder:

```bash
scripts/package_skill.py <path/to/skill-folder>
```

An output directory is optional and goes in as the second argument. The guide's own example uses `./dist`:

```bash
scripts/package_skill.py <path/to/skill-folder> ./dist
```

The script validates the skill first and produces the zip file only if validation passes.